**Backup model ignored a tool result that's right there in `content`**

*Streaming with Claude API server-side fallback (beta). The first model ran a server tool, wrote a few lines, then refused. The model that took over seemed blind to the tool result, though I can see it in the response. I figured it inherits the whole turn?*

It inherits less than that. After a refusal partway through a stream, the fallback model continues from the first model's `text` blocks only. Every other block the first model produced, such as tool blocks or thinking, stays in `content` where you can see it, but the fallback model doesn't read it. A block being present in the response therefore doesn't mean the second model used it.

If the request enables Resumable Messages, different rules decide which blocks stay in `content`.